SuperMe is a connector in the Claude marketplace, and it can be added to Claude from its listing there. The listing sums up the connector in one line: "Ask people who've been there, get multiple perspectives, and make better decisions about your work." That description names three things in order, which are putting a question to people with relevant experience, hearing several viewpoints on it, and using those viewpoints to decide something about one's own work.